**The review says our REVIEW.md instructions "link to a file this pull request modifies, or carry more links than the review checks." What was skipped, and what do I look for?**

That wording on the **Claude Code Review** check run means Claude Code's Code Review skipped either your root `REVIEW.md` (the repository's review instructions) or as many subdirectory `REVIEW.md` files as the message counts. Inspect each skipped file for three causes:

* more than 64 Markdown links
* a malformed Markdown link the review can't parse
* a link to a file or folder this pull request changes, where the review couldn't leave out just the lines with that link

If the skipped file is the root `REVIEW.md`, check the files it includes for the same causes.